A bakery owner already texts her Claude Code assistant from her phone, and now she wants her husband to be able to message it as well.

With the iMessage channel plugin (`imessage@claude-plugins-official`), she adds him to the allowlist, the list of senders permitted to reach the assistant. The command is `/imessage:access allow <handle>`, where the handle is a phone number or an email address. The two forms look like this, both with sample values:

```
/imessage:access allow +15551234567
/imessage:access allow someone@icloud.com
```

She substitutes her husband's real number or email. If she runs `/imessage:configure` and says she wants a partner, a friend or a couple of people let in, that skill tells Claude to ask for each handle, offer to run the allow command for each one, and stay on the `allowlist` policy.